### Is there a download permission for files?

*Looking for something like `DownloadFile` on Claude Platform on AWS so I can allow file details but withhold contents. Can't spot it.*

No separate action maps to the download route. `GetFile`, in the `aws-external-anthropic` IAM namespace, authorizes both the metadata route and the content route, while uploading is a different permission:

```text
POST /v1/files               -> CreateFile
GET  /v1/files/{id}          -> GetFile
GET  /v1/files/{id}/content  -> GetFile
```

As a result, a principal with read-only access can download file bytes and is not limited to listing files. If someone should only enumerate files, `GET /v1/files` has its own action, `ListFiles`, which you can grant without `GetFile`.